Lab meeting is in an hour, and a rotation student has a finished analysis but no figures. His supervisor expects one picture showing the direction cells flow and another showing how far along each cell is.

He ran `run_velocity_analysis`, the complete RNA velocity pipeline in the veloVI reference of the scvi-tools skill in Anthropic's bio-research plugin. That document pairs it with two plots: streamlines drawn on the UMAP embedding with scVelo (`scv`) and colored by cell type, and a scanpy (`sc`) UMAP colored by latent time, a pseudotime derived from velocity.

```python
adata_velocity, model = run_velocity_analysis(adata)

scv.pl.velocity_embedding_stream(
    adata_velocity,
    basis="umap",
    vkey="velocity",
    color="cell_type"
)

sc.pl.umap(adata_velocity, color="latent_time")
```

The keys `velocity` and `latent_time` match the names under which the function saved its results.